**How to write error messages for a slash command, following the plugin-dev templates**

These steps follow the templates in documentation-patterns.md, a reference in the command-development skill of the plugin-dev plugin (Anthropic's claude-plugins-official repository). In a Claude Code slash command file, `$1` is the first argument the user passes.

**1. Catch a missing argument.** Test `[ -z "$1" ]`. Name the argument, show the USAGE line and an EXAMPLE, ask the user to try again, and exit. The template's `/validate` command states "The 'file-path' argument is required." and gives `/validate src/app.js` as its example.

**2. Catch a file that does not exist.** Test `[ ! -f "$1" ]` and report the path, followed by causes and checks:

```markdown
  COMMON CAUSES:
  1. Typo in file path
  2. File was deleted or moved
  3. Insufficient permissions

  SUGGESTIONS:
  - Check spelling: $1
  - Verify file exists: ls -la $(dirname "$1")
  - Check permissions: ls -l "$1"
```

**3. Detect a failed script.** Run it with the bash execution syntax, an exclamation mark followed by a backticked command, and check for a non-zero exit code:

```markdown
!`risky-operation.sh`

if [ $? -ne 0 ]; then
```

**4. Structure the failure message.** Use four headings: WHAT HAPPENED, WHAT THIS MEANS, RECOVERY STEPS and NEED HELP?. The last points to a troubleshooting guide and gives an error code to quote to support.

**5. State the consequences and the way back.** The template warns that changes may be partially applied, the system may be in an inconsistent state, and manual intervention may be needed. Its recovery steps run in this order: check the operation logs, verify system state, roll back if needed, fix the underlying issue, retry the operation.